# Troubleshooting `400` and `404` responses from the transparency log

This entry covers the Access Transparency transparency log (beta, for eligible customers) in the Compliance API. A checkpoint is the log's signed commitment to its entries, and tiles are the blocks of hashes that tlog-tiles clients download.

**The consistency endpoint returns `400`.** Check `from` on `GET /v1/compliance/transparency_log/consistency`. Valid values run from 1 up to the latest checkpoint's tree size, and anything outside that range is rejected. The upper bound itself is valid and yields an empty proof.

**You sent `from=0`.** Skip the call. Every log extends the empty log, so a held checkpoint of tree size 0 has nothing to prove. Adopt the latest checkpoint directly.

**The log cannot prove that it extends a checkpoint it signed for you earlier.** Do not file this as a mistake in your request. It is a verification failure.

**A tile request returns `400`.** The `level`, the `index` or the partial-tile width in `GET /v1/compliance/transparency_log/tile/{level}/{index}` is malformed. Paths follow the tlog-tiles grammar exactly: large trees use indexes shaped like `x001/234`, and a partial tile takes the suffix `.p/{width}`.

**A tile request returns `404`.** There are two tile-specific causes. The position may lie beyond the current tree size. Alternatively, you asked for a partial tile that has since filled, in which case the full tile exists and you should request it. That fallback belongs to the client under tlog-tiles, and standard clients already perform it.

**Every endpoint returns `404`.** The log is created only when the first Access Transparency event is recorded after enablement.